**Q: We evaluated our Claude app thoroughly before launch and it passed. Can we retire the eval now that it's in production?**

No, keep it running. An eval, meaning a set of test cases plus the answer you expect for each, still has work to do after launch because two things keep changing. First, your team will edit the prompt, and an edit can break answers that used to be right. Second, the real inputs your app receives change over time until they stop looking like the ones you tested. Each kind of change needs its own check. Run the eval on every prompt edit before it ships, so a regression is caught before a customer gets a wrong answer. Then grade live traffic after shipping, so you notice a slow drop in accuracy as inputs shift.